**Keeping the open file out of messages in VS Code**

A developer using Claude Code in VS Code can stop the open file from being added to messages by switching off one setting. Text that has been selected continues to be attached either way. The control has been available since Claude Code 2.1.271 and goes by the name Attach Open File.